**Hi all! I'd love to show users a condensed version of Claude's reasoning in my Rust app. Is that a request option, or do I shorten the thinking myself?**

It is a request option called the thinking display mode. In the Claude API Rust SDK you set it on the adaptive thinking config by chaining `.display(...)`, and `ThinkingDisplayMode::Summarized` asks for summarized thinking:

```rust
use anthropic::types::messages::{ThinkingConfigAdaptive, ThinkingDisplayMode};

let params = params
    .thinking(ThinkingConfigAdaptive::new().display(ThinkingDisplayMode::Summarized));
let message = client.messages().create(params).await?;
```

Both types live in `anthropic::types::messages`, and `params` is your `MessageCreateParams`. To show the result, loop over `message.content`, match `ContentBlock::Thinking(block)` and read `block.thinking`. Which thinking settings a request can use depends on the model you call.